**Two bugs in our Claude app: the summary we display sometimes isn't parseable, and our inventory lookup tool sometimes gets bad arguments. Same fix for both?**

They need different fixes, and the Claude API's structured outputs have a feature for each. Decide by asking what is breaking:

- **The response itself.** Your unparseable summary calls for JSON outputs. Send a schema in `output_config.format`, which sets the format of Claude's response.
- **The tool inputs.** Your inventory lookup calls for strict tool use. Set `strict: true` on the tool, which guarantees schema validation on tool names and inputs.

The response schema does not apply to tool calls, so JSON outputs alone would leave the second bug in place. Since you have both problems, you can enable both features in the same request.